Amara runs platform engineering at a publishing house whose Claude Console organization has separate workspaces for the editorial and audiobook teams. She needs two keys. One is for a tool that only the editorial team uses, and the other is for a script that does administrative work across both teams.

Personal keys, which act as their user, and service account keys, which act as a service account, offer two kinds of reach in the Claude Console. A key can be scoped to one workspace. A key can also work on admin endpoints and across every workspace the account can reach.

For the editorial tool, Amara scopes the key to the editorial workspace. For the administrative script she chooses the wider option, from an account that can reach both workspaces. That key covers the workspaces its account can reach and has the same permissions as the account.